# Worked example: two engineers maintain one Claude Code dashboard

Priya and Marco belong to the same organization on a Team plan. Priya asked Claude Code to publish an artifact, a live page on claude.ai, showing deploy failures across several tabs.

**Opening it up.** The dashboard started private, as new artifacts from a session do. Priya opened it in her browser, used **Share** in the page header, and granted access to everyone in the organization. Granting access to specific people was the other choice. Both are available on Team and Enterprise plans, and her colleagues sign in to claude.ai as members of the organization to see the page.

**Adding a co-author.** In the share dialog, Priya added Marco and selected **Editor** as his role, which is also a Team and Enterprise feature.

**Marco's edit.** His session didn't create the artifact, so he had two ways to reach it: give Claude the URL or attach it with `/artifacts`. He used the URL.

```text
Update https://claude.ai/code/artifact/5fbea6f3-... with today's numbers.
```

Claude pulled the current content and republished it with his changes. Everyone who had the page open saw the update live. Priya uses the same two methods when she updates the dashboard from a later session of her own.

**Pointing people at one tab.** Priya wanted links that open particular views, so she asked:

```text
Give me a link to each tab of the deploy failures dashboard.
```

Each link was the artifact's link with an anchor on the end, such as `#overview`.